**If I adopt the SDK helper for Claude message threads, what's still my job?**

Persistence. The thread helper in Anthropic's SDK (`client.beta.messages.thread` in Python) handles the mechanics of the message threads beta: it builds every request, attaches the beta header, tracks the full conversation, and replays that conversation when the API can't continue the thread.

Its record of the conversation exists in memory only, for as long as the helper object does, and it is saved nowhere else. The server's thread is no backup either, as it is best-effort and short-lived. When a conversation has to outlast your process, for example a chat that someone resumes the next day, store the messages yourself.